Rule R6 (Invisible modifications) in the English language arts reference of Anthropic's `k12-lesson-differentiation` skill includes the instruction "Do not announce scaffold removals to students." If a scaffold such as an organizer appears in Task 1 but not in Task 3, its absence is silent. No label, aside or comment marks the change, so lines like "(No organizer this time)" or "Try it without the frame" are not printed.